Kwame, a cloud administrator at a publishing house, is drawing up a list of which AWS roles do what for a new editorial agent. He sees one role attached to the agent's definition and writes it down as the role that the agent's sandbox executes under.

That entry is wrong. In the Claude Managed Agents beta on Amazon Bedrock, the role on the agent is `execution_identity`, written as `{"type": "aws_role", "role_arn": "<role ARN>"}`. It is the IAM role that a session of the agent can take when its create-session request names no role. It is not the execution role of the session's sandbox. Kwame should list `execution_identity` as the agent's fallback role for sessions and treat the sandbox's execution role as a separate item, since the `role_arn` returned by `POST /anthropic/v1/agents` does not describe it.